A mapping in Claude Enterprise is the rule that membership in an identity provider (IdP) group grants a role in Claude, and it needs careful handling. Once it is live, changing it changes access for every member it covers, and reversing it means a second mass change, not a simple undo. The group structure itself is low stakes by comparison: groups can be added or renamed, and their attached roles changed.